**I keep tweaking my `--append-system-prompt` text and relaunching Claude Code with `--continue`, but the new wording seems to be ignored. Bug?**

It's the default behavior. The `--system-prompt-snapshot` flag defaults to `on`, which reuses the system prompt recorded on the conversation's first request wherever recording applies. In that state, changed flag text takes effect only after the conversation is compacted or when you start a new one.

While you iterate on wording across `--continue` runs, pass `off` so that Claude Code rebuilds the prompt on every request:

```bash
claude --continue --append-system-prompt "Draft rules" --system-prompt-snapshot off
```

The flag requires Claude Code v2.1.257 or later.